Escalation router, one of the agent ideas in the Agent SDK workshop (anthropics/agent-sdk-workshop), looks at a ticket and decides which team or person owns it. The workshop maps it to the `support` and `knowledge` tool categories, both part of the existing tool library, so the idea needs no additional tool. Its only sub-agent is `classifier`.